# How to Read a Zoom OAuth Scope Name

Zoom OAuth scopes are permissions that an app requests during OAuth authorization, and they set what the app can access. That definition comes from `skills/general/references/scopes.md`, a reference file in the Zoom plugin. The plugin is partner-built, lives in the anthropics/knowledge-work-plugins GitHub repository, and helps Claude plan, build and debug Zoom integrations. Its patterns allow a scope name to be read in three steps.

1. **Find the resource.** The first part names what the scope covers, such as `user` or `webinar`.
2. **Find the level.** In the pattern `resource:read`, access is read-only. `resource:write` means read and write, and `resource:master` means full access including delete.
3. **Look for `:admin`.** Without the suffix, the scope applies to the current user. With it, as in `resource:read:admin`, `resource:write:admin` or `resource:master:admin`, the same level applies to all account users.

Applied to the user resource, the reference describes `user:read` as viewing a user profile, `user:write` as updating user settings and `user:master` as full user access. The names `user:read:admin`, `user:write:admin` and `user:master:admin` are the account-wide counterparts.

Webinars follow the same shape. Viewing webinar details is `webinar:read`, creating and updating webinars is `webinar:write`, and full webinar access is `webinar:master`. Adding the suffix gives `webinar:read:admin`, `webinar:write:admin` and `webinar:master:admin`. By these steps, `webinar:write:admin` reads as permission to create and update webinars for all users in the account.